**Code review: moving a Claude file upload from AWS to Microsoft Foundry**

The script under review calls the beta Upload File method, a `POST` to the `/v1/files` path with a form-data body. The original command targets Claude Platform on AWS, where the host names the region and a header names the workspace:

```bash
curl https://aws-external-anthropic.$AWS_REGION.api.aws/v1/files \
    -H 'Content-Type: multipart/form-data' \
    -H 'anthropic-version: 2026-10-21' \
    -H "Authorization: Bearer $ANTHROPIC_AWS_API_KEY" \
    -H "anthropic-workspace-id: $ANTHROPIC_AWS_WORKSPACE_ID" \
    -F 'file=@/path/to/file'
```

The author's Foundry draft changed the URL but left the `Authorization: Bearer` line in place.

**Comment 1, authentication.** The Microsoft Foundry upload sends its key in an `api-key` header. Replace the bearer line. The Foundry command also has no `anthropic-workspace-id` header, so that line can go too. The corrected version reads:

```bash
curl https://$ANTHROPIC_FOUNDRY_RESOURCE.services.ai.azure.com/anthropic/v1/files \
    -H 'Content-Type: multipart/form-data' \
    -H 'anthropic-version: 2026-10-21' \
    -H "api-key: $ANTHROPIC_FOUNDRY_API_KEY" \
    -F 'file=@/path/to/file'
```

**Comment 2, content type.** Keeping `Content-Type: multipart/form-data` is right. Upload File takes its body as form-data on both platforms. Note also the `/anthropic` segment that comes before `/v1/files` in the Foundry URL.

**Comment 3, error logging.** The script records only the HTTP status when an upload fails. Please log `error.details.error_code` from the response body too. Status 400 covers `storage_quota_exceeded`, `organization_on_hold`, `cmek_key_network_blocked`, `cmek_key_disabled` and `claude_code_key_creator_not_member`, and the status cannot tell them apart. Add a fallback branch as well, since the general HTTP errors that any method can return also apply to Upload File.